Polling for work and sending tool results are both part of a self-hosted sandbox worker's job on Claude Models on Google Cloud (Anthropic managed), and neither is a read-only action. The first depends on `environments.processWork` and the second on `sessions.update`. A worker that was granted only `roles/claude.viewer` has neither permission, and Google Cloud answers those calls with HTTP 403. Granting `roles/claude.user` or `roles/claude.admin` on the Google Cloud project fixes this, because either role covers everything the worker needs.